**The campaign log rolls back to chapter one**

In a tabletop role-playing app, a narrator agent writes each session's events into a campaign document. Terraform declares that document with an opening paragraph, and after some applies the plot is back to that paragraph.

Agents edit memory documents during sessions, so a configuration that also manages a document's content can overwrite their edits. In the Anthropic Terraform provider, a Managed Agents memory document is an `anthropic_beta_memory` resource. For a document that the agent owns, tell Terraform to ignore changes to its content:

```hcl
resource "anthropic_beta_memory" "campaign_log" {
  # existing arguments stay as they are

  lifecycle {
    ignore_changes = [content]
  }
}
```

Add the same `lifecycle` block to the resource of each document that agents own, such as a character roster that the narrator also updates.